"How Anthropic enables self-service data analytics with Claude", Anthropic's article of June 3, 2026, locates the complexity of self-service agentic business analytics mainly in the ambiguity of the data. The central problem, by the authors' account, is the ability to map a user's question to specific and up-to-date entities in the data model and to know the correct way of working with them. If that can be done, they say, "the resulting execution and SQL becomes trivial."